**Where the MCP tunnel setup component renews the server certificate**

The setup component of a Claude Enterprise MCP tunnel has renewal steps for the server certificate, and they apply only when the setup component issues that certificate. Run them in a cluster or on the first Docker Compose host. Two kinds of install skip them. If you issue the certificate, you renew it yourself. On an added Docker Compose host that copies the certificate from the first host, don't renew; renew on the first host if its certificate needs it, then copy the new one.